**What does the Pitch Agent template in Anthropic's financial-services repo actually do, and how is it related to the Cowork plugin with the same name?**

The Pitch Agent managed-agent template lives in the `managed-agent-cookbooks/pitch-agent` directory of the GitHub repository anthropics/financial-services. It covers the pitch workflow end to end, going from comps, precedents and an LBO through to a branded pitch deck.

It has the same source as the `pitch-agent` Cowork plugin. The difference is the surface: analysts install the Cowork plugin, while this directory is the Managed Agent cookbook for `POST /v1/agents`, which a platform team deploys behind its own workflow engine. The directory is a deploy manifest that references the plugin's canonical system prompt and skills.